**Cutting the cost of bulk Claude requests in half**

When an application has a large number of Messages requests to send to Claude, it can lower the cost of that work by 50% by submitting the requests together and collecting the answers later. Processing happens asynchronously: the requests go in as one group, and the results are fetched once the group has finished. Anthropic's feature for this kind of high-volume job is called Message Batches, and developers reach it through the Message Batches API.